**Skills in the Form.io plugin for Claude: which ones?**

The plugin's Claude marketplace listing shows these six skills among its contents:

- formio-actions, a reference for configuring Form.io actions (server-side behavior)
- formio-angular, the Angular framework implementor
- formio-angular-form, for embedding a Form.io form in an Angular application
- formio-angular-resources, for adding, regenerating or repairing one resource NgModule
- formio-api, the Form.io API reference
- formio-application, the default "build me an app" orchestrator

Three of the six are specific to Angular. These skills ship together with the Formio MCP server, which runs on the user's computer.